Async tools in Claude Managed Agents (beta) change what the `session.status_idled` webhook can tell you. That webhook normally indicates an agent awaiting input, but an async tool call can be waiting for your answer while the session's status is still `running`, and `session.status_idled` might not fire for that call. The place to answer these calls is the session's event stream, as each one arrives.